A developer at a coworking company wants to read and set when a space shows as free or busy, and to report on spaces given up after a timeout. He requested only permissions starting with `workspace:` and wonders whether that list is complete. The granular-scopes reference in the Zoom plugin, in Anthropic's knowledge-work-plugins repository, shows one gap. In Zoom Workspaces, Get Workspace Calendar Free/Busy Event uses the OAuth scope `workspace:read:workspace:admin`, and Set Workspace Calendar Free/Busy Event uses `workspace:write:workspace:admin`, the same scope listed for Create a workspace. List released workspaces by timeout is different: although it sits among the Workspaces endpoints, it uses a Zoom Rooms scope, `zoom_rooms:read:list_release_infos:admin`, so his timeout report needs that string added.